Prompt caching is a Claude API feature that lets developers cache prompts and reuse them. It can reduce latency by up to 80 percent and costs by up to 90 percent. The feature launched in beta on August 14, 2024, and on December 17, 2024 it became available without a beta header.